A conservation biologist who has collected field samples abroad is curious about models trained on genes from wild species. She wants to know on what terms such genetic material was gathered and whether its origin can be traced.

Basecamp Research addresses this for BaseData, the dataset used to train EDEN, its biological foundation model, which Claude can reach through the EDEN by Basecamp Research connector. The company makes two statements. Every BaseData sequence, it says, is collected under informed-consent and benefit-sharing agreements. It also says that each sequence is traceable to country-specific collection permits.

Both statements apply to every sequence, in a dataset that Basecamp Research says was collected across 200+ sampling expeditions in 30+ countries.